The Activity Feed's timing rules in Anthropic's Compliance API come down to three points. A new event is queryable within 1 minute of occurring. Organization activity is retained for 6 years. Recording is not retroactive, so activity from before the Compliance API was first enabled for the organization is never backfilled. One exception applies to organizations enrolled in Access Transparency: their Access Transparency events are recorded even while the Compliance API is off, which means the feed can hold some that predate first enablement.